"Do I ask it a question, hand it a document, or tell it to build something?" A freelance developer new to Anthropic's Engineering plugin is unsure how to phrase a request about her client's software design.

All three approaches fit, because the plugin's `/architecture` skill has three modes. The first creates an ADR (Architecture Decision Record, a written record of a design choice), and its example prompt is "Should we use Kafka or SQS for our event bus?" The second evaluates a design, as in "Review this microservices proposal". The third is system design, as in "Design the notification system for our app".

Her client has already drafted a plan and wants a second opinion, so evaluation is the mode she needs:

```
/architecture Review this microservices proposal
```